**Q: I'm building my first MCP server and I see it can expose something called "prompts." I know what a prompt is when I chat with Claude, but what does the word mean on the server side?**

In an MCP (Model Context Protocol) server, a prompt is a pre-built set of instructions that you, the server author, write ahead of time. Clients that connect to your server can use those instructions in place of composing their own prompts from scratch. A useful mental model is a carefully crafted template: you put the effort into the wording once, and people who use it get better results than they would likely get from whatever they came up with on their own. A server that manages documents, for example, might offer a ready-made prompt for rewriting a document in Markdown.